**Simple compaction**

Simple compaction is the recommended client-side way to shorten a Claude API conversation on models with preserved thinking, such as Claude Fable 5.1, where replayed thinking must match the history that produced it. The client summarizes the conversation into one plain user message, then starts the next request with that summary and the new user turn. No earlier turns and no earlier thinking are replayed, so no thinking remains to fail the check. "Summarize the last N turns and drop the rest" also qualifies, provided nothing older than the summary is replayed verbatim.